**Planning memo: four customer environments for a product built on the Claude Messages API**

Our recipe assistant prompts Claude through the Messages API, which we currently reach directly through the Claude API. Four customers have asked to run it on the platform that they already use. This memo records whether the Messages API is supported on each one.

*Customer A uses Microsoft Foundry.* The Messages API is supported there. Foundry falls under the same support entry as the Claude API and the AWS and Google Cloud platforms: Available, all models.

*Customer B uses Amazon Bedrock.* The status is Available for all models.

*Customer C uses Amazon Bedrock (bedrock-runtime).* The name differs from Customer B's, but the Messages API status is identical, Available for all models. We do not need to plan a reduced model list for this customer on the grounds of Messages API support.

*Customer D uses Claude Platform on AWS.* This platform supports the Messages API for all models as well. We should track it on its own line, because Anthropic lists it separately from both Amazon Bedrock entries.

For later requests, the complete set of routes to the Messages API is the Claude API, Amazon Bedrock, Amazon Bedrock (bedrock-runtime), Claude Platform on AWS, Microsoft Foundry and Claude Models on Google Cloud, in both its Anthropic managed and Google managed versions. All models are listed as available on each of them.

This memo settles only Messages API support and model coverage. The integration work for each customer is a separate item.